`/claude-api latency-optimize` distinguishes settings under measurement from settings that have been adopted. While a setting is only being measured, this claude-api skill workflow keeps it in a test runner or behind a flag. The workflow also regards any edit to the Claude API application as a proposal up to the point when it has been measured, even if the user's request authorized making that edit.